**Where does Claude Code keep its spelling dictionary? It keeps underlining our product's name and I want to add it to the list.**

Claude Code has no word list of its own. It runs an external checker, which is aspell, hunspell, or ispell, and a word in the prompt input counts as misspelled when that program says so.

To stop the underline, add the product name to your checker's personal dictionary. The steps for that are in the checker's own documentation, so follow the instructions for the program Claude Code is running. Then restart Claude Code, since it picks up the new word only after a restart.